**Briefing: The Claude Opus 4.8 Build Day Hackathon**

**The event.** Anthropic brought founders and builders to San Francisco on June 13, 2026, for a 12-hour hackathon built around Claude Opus 4.8. Applications exceeded 1,500, and 310 people took part, many of them traveling from around the world. Each participant received $500 in credits and had one day to turn an idea into a working demo.

**The results.** Anthropic named three winning teams in an article dated June 17, 2026.

- **First place went to Tekton, by Holly Tang and Austin Burgess.** Tekton is a 3D reconstruction platform for historic buildings. A user names a building, and Claude researches it by gathering schematics, construction documents, photographs and diagrams. Claude then assembles a 3D model across 339 incremental construction states.
- **Second place went to Sim Francisco, by Tanmayi Priya Dasari and Tejas Prabhune.** This digital twin, or working model, of San Francisco's population has 10,000 synthetic residents drawn from US Census data. Each has their own demographics, personal history and worldview, sits on a map of the city and reacts to news in real time. When asked a question, the system polls the entire synthetic electorate neighborhood by neighborhood.
- **Third place went to Custom Universe, by Jake Stevens and Mauricio Pereira.** This real-time engine turns a single phone photo into an editable, photorealistic 3D scene. A photographed chair, for example, becomes a 3D object that can be dropped into a scene, restyled with a text prompt and moved while the rendered image updates. It relies on open-source models and algorithms and is free to use, and the team says users can run it on their own GPUs.